**Q: I'm adding browser use to a Claude Messages API request and can't work out what to put for `name`. Also, where do I define click, screenshot and so on?**

Leave `name` out, and don't define the individual tools. Browser use and computer use are client toolsets: a single entry in `tools` declares a fixed set of member tools, and Anthropic defines their names, descriptions and input schemas. The dated `type` fixes the member names, which is why the entry takes no `name`:

```json
{
  "type": "browser_toolset_20260801"
}
```

For computer use, the type is `computer_toolset_20260801`. Your application still runs every call that Claude makes to a member. The member list stays fixed for a given version, because new members arrive only with a new dated `type`.